Every month a budget analyst at a hospital group types out nearly the same requests: pull the standard reports, explain why the numbers moved, put it all in a chart. She would like to stop rebuilding them from scratch.

Anthropic's finance and strategy team dealt with this kind of repetition by taking the four queries it kept re-running and encoding them as skills in Claude Cowork. The four were:

- an insight agent for ad-hoc questions;
- a financial statements skill that produces standard reports;
- a variance analysis skill that explains deltas rather than only flagging them;
- a dashboard builder that generates interactive HTML dashboards from a description of what the user wants to see.

Anthropic's guide "How teams at Anthropic use Claude Cowork" describes this as the jump to building skills, which followed the team's ad-hoc questioning of live warehouse data.